**Decision guide: does Mac Disk Cleaner fit the job?**

The questions below compare a storage task with what the Claude marketplace listing for the Mac Disk Cleaner plugin says it offers.

*Is the computer a Mac?* The plugin is described as a way to recover disk space on Mac, and that is the only platform its listing names.

*What kind of cleanup is needed?* Three kinds of help are listed. Someone who wants to empty caches is covered by its cache clearing. Someone trying to learn which files take up the most room can use its search for large files. A person unsure where to begin can turn to its smart storage recommendations.

*Does the language matter?* According to the listing, Mac Disk Cleaner "Works in any language."

*What comes with it?* The plugin consists of two components, `mac-cleanup` and `disk-explorer`. Both names appear in the listing's "What's included" list.

*Where is it found?* The plugin's page is claude.com/marketplace/plugins/mac-disk-cleaner, where an "Add to Claude" link opens in a new tab.